# Annotated rewrite: keeping a "show reasoning" feature alive on Claude Sonnet 5.6

Suppose a Python app on Claude Sonnet 4.6 lets users read the model's thinking text. Its original Messages API call is:

```python
client.messages.create(
    model="claude-sonnet-4-6",
    max_tokens=16000,
    thinking={"type": "enabled", "budget_tokens": 10000},
    messages=[{"role": "user", "content": "..."}],
)
```

**Stage one: make the request valid.** Claude Sonnet 5.6 returns a 400 error for the `"enabled"` thinking type. Adaptive thinking replaces it, and the effort level goes in a separate `output_config` parameter:

```python
client.messages.create(
    model="claude-sonnet-5-6",
    max_tokens=16000,
    thinking={"type": "adaptive"},
    output_config={"effort": "medium"},
    messages=[{"role": "user", "content": "..."}],
)
```

This call succeeds, yet the feature shows nothing. Claude Sonnet 4.6 defaults to `"summarized"` thinking display, as do Claude Sonnet 4.5, Sonnet 4 and Haiku 4.5. On Claude Sonnet 5.6, a `thinking` block has a signature and no text unless `display` is set. The reasoning is hidden, and so are the progress updates that the model writes between tool calls.

**Stage two: ask for the text.** Change one argument:

```python
thinking={"type": "adaptive", "display": "summarized"},
```

That value returns reasoning summaries along with progress updates. An app that wants only the updates uses `"updates"`, which requires the `thinking-display-updates-2026-08-18` beta header.

**Stage three: render it.** Walk through the content in arrival order, showing `text` blocks and those `thinking` blocks that aren't empty. If the app uses tools and should narrate its work, the prompt can also ask Claude Sonnet 5.6 for progress updates.